# Four Parts of a Client Report Compared

The `client-report` skill in Anthropic's anthropics/financial-services repository describes a client's portfolio from several angles. Steps 3 to 7 of its workflow differ in the question they answer and in the format they take.

| Part | Question it answers | Format |
|---|---|---|
| Allocation and holdings (steps 3 and 4) | What does the portfolio hold? | A chart and two tables |
| Market commentary (step 5) | What did markets do, and what was the effect? | Brief prose |
| Activity summary (step 6) | What happened in the accounts? | Five kinds of activity |
| Planning notes (step 7) | Where does the plan stand? | Four topics |

The allocation overview pairs a pie chart or bar chart of the current allocation with a table whose columns are asset class, % of portfolio, $ value and benchmark %. Holdings detail works at the level of the individual security, listing security, asset class, shares, price, value, % of portfolio and quarter-to-date (QTD) return.

Market commentary is tailored to the reader's sophistication. It spends 2-3 sentences on what happened in markets this quarter, explains how that affected the portfolio, and gives 2-3 sentences of outlook and positioning rationale. Retail clients get no jargon, while sophisticated investors can be given more technical language.

The activity summary looks back over the reporting period. It records trades executed, contributions and withdrawals, dividends and interest received, fees charged, and rebalancing activity.

Planning notes turn to the client's goals. They cover progress toward financial goals such as retirement and education, any plan changes or recommendations, upcoming action items, and the next review date.